# Comparison: two audits and one fix in the BigCartel Sales & CRO Skills plugin

BigCartel Sales & CRO Skills - Automations.app, available in the Claude marketplace on claude.com, bundles 10 skills with optional Poptin setup guidance. Its purpose is to audit a Big Cartel shop URL and convert weak traffic, carts or sales into focused conversion tests. Three of its skills touch on lost sales, and their listing descriptions differ in scope, inputs and result.

| Skill | What it examines | Stated result |
|---|---|---|
| `audit-big-cartel-store` | Sales and conversion friction across home, collection, product, cart and public checkout entry | A ranked, evidence-backed action list |
| `audit-big-cartel-cart-and-checkout` | Cart or checkout drop-off | Reduced shipping, variant and payment surprises |
| `improve-big-cartel-shipping-and-trust` | Unclear shipping regions, dispatch, taxes, returns, preorder delivery or trust signals | Fewer failed sales from those causes |

The two audits differ first in breadth. The store audit runs from the home page to the public entry point of checkout. The cart and checkout audit narrows attention to drop-off, where shoppers abandon an order in progress.

Their described inputs differ as well. `audit-big-cartel-store` audits a shop URL. `audit-big-cartel-cart-and-checkout` uses public storefront signals together with merchant-supplied funnel data, where a funnel is the series of steps a shopper passes through on the way to an order.

The third skill is framed as an improvement rather than an audit. `improve-big-cartel-shipping-and-trust` starts from a named set of causes, such as unclear returns or preorder delivery, and seeks to cut the sales that fail because of them.